The customer-managed key option isn't tied to a single storage model. It encrypts an organization's data using a key that the organization holds in its own key management service, and it works in two settings. With Enterprise Frontier Safeguards (EFS), the beta Zero Data Retention offering that writes to a bucket the customer owns, the organization's own key is the recommended choice over an Anthropic-managed key. With Anthropic-managed storage on Claude Platform, the option is available through Enterprise Data Controls.